**A parser complaint in the middle of a grading run**

Halfway through testing his documentation chatbot, Idris sees a red log line and wonders whether the run has died:

```
ERROR:root:XML parsing error: mismatched tag: line 9, column 182
```

That same message appeared in the recorded end-to-end evaluation of the July 2024 Claude Cookbook guide "Retrieval augmented generation". In that Python notebook, Claude 3.5 Sonnet judged each answer and replied in XML, with an `<explanation>` and an `<is_correct>` value inside `<content>`. The error was logged on a response whose explanation mentioned tags such as `<examples>`, `<thinking>` and `<answer>` in ordinary prose, without closing them. The evaluation did not stop and went on to the next question.

Idris can look at the judge's response printed near the error and check whether its explanation quotes tag names, which is likely when the question is itself about XML prompting.